An organization on the Claude API remains the place where user profiles and enrollment links are created, even for a company that serves Claude through a cloud platform. Enrollment links are what the company's customers (end customers) use to apply to Anthropic for zero data retention (ZDR). Such a company contacts its account team before accepting the Platform Zero Data Retention terms, because the team might have to set up access first.